# Worked example: provisioning Claude Code plugins on a fresh machine

A developer is preparing a new machine that will run Claude Code non-interactively with `claude -p`. The `/plugin` command doesn't run in that mode, and Claude replies `/plugin isn't available in this environment.` Plugins that were installed earlier do load, so the installation happens beforehand from the shell, using `claude plugin` commands.

```bash
claude plugin marketplace add anthropics/claude-plugins-official
claude plugin install commit-commands@claude-plugins-official
```

**Line 1.** A marketplace is a catalog of plugins. Anthropic's official marketplace isn't registered on a machine where nobody has yet opened an interactive Claude Code session. A script that installs from it on such a machine has to add it first.

**Line 2.** `claude plugin install` installs a plugin without starting a session. No scope is given here, so the default applies, which is user scope: the plugin is enabled for this user in every project on the machine. Adding `--scope project` or `--scope local` selects a different scope. For example, `claude plugin install formatter@your-org --scope project` prints `Installed plugin: formatter@your-org (scope: project)` in a terminal when it finishes.

**A variation.** Some plugins have a `command` source, meaning that they install by running a command that their marketplace names. `claude plugin install` displays the command and waits for acceptance before running it. An unattended script has no one to respond, so it passes `--yes` to accept.

**Loading the result.** Any new session started after the script picks the plugin up. If the developer already has a session open, running `/reload-plugins` in it loads the plugin.